To work out who can see the event fields in your Access Transparency transparency log (beta), list the keys that can read your organization's Activity Feed in the Compliance API. Count keys held at the parent-organization level as well, since they qualify. Every one of those keys can read the whole log, down to the contents of its entry bundles, the responses that carry the leaf bytes of events. Nothing narrower exists to restrict this, because the log has no permission of its own and relies on the feed's Compliance Access Key and its `read:compliance_activities` scope.